**Q: I've practiced for twenty years, and I keep hearing that AI brings a whole new set of professional duties. Does supervising Claude really differ from supervising anything else?**

In Anthropic's view, the duties are ones you already have. Keeping a lawyer in the loop, checking Claude's output against primary sources and documenting AI use reflect the same supervision and competence duties that apply to any tool. ABA Formal Op. 512 (2024) and later state and local bar opinions apply existing duties instead of prohibiting use. The same posture has a second benefit: it keeps the work on the right side of unauthorized-practice questions, which are surfacing where people use AI tools in place of a lawyer rather than under one. This is Anthropic's perspective and not legal advice.